# Checklist: taking a new plugin from pilot group to organization-wide launch

Use this list for an organization-owned plugin created through the Claude Enterprise Plugins API. The write calls need an Enterprise Admin API key; `POST` and `DELETE` endpoints accept the `write:plugins` scope.

**1. Check what the new plugin inherits.** It has no installation settings (the values that determine who can use it) at creation, so it takes the default of its marketplace, the container it lives in. That default is `not_available` unless someone set another. Read `organization_installation_preference` on the plugin; `organization_installation_preference_inherited: true` means the marketplace default supplies the value.

**2. Pick a value for the pilot.** The choices for `installation_preference` are `required` (installed, not removable), `auto_install` (installed, removable), `available` (installable on request), and `not_available` (hidden). The marketplace object carries its default in `default_installation_preference`.

**3. Set it for the pilot group.**

```
POST /v1/organizations/plugins/{plugin_id}/installation_settings/{target}
```

**4. At launch, set the organization-wide value** with the same endpoint. From then on the plugin ignores its marketplace default. If you later remove this setting, the plugin returns to that default, or to `not_available` when the marketplace has none.

**5. Remove the pilot group's setting.**

```
DELETE /v1/organizations/plugins/{plugin_id}/installation_settings/{target}
```

Skipping this step leaves pilot members on their old value, because a group's setting replaces the organization-wide value and does not add to it. A launch at `required` with the pilot group still holding `available` gives pilot members `available`.

**6. Look before deleting the group itself.** Deleting a group clears its settings from every plugin, including plugins unrelated to this launch.